If a Claude response stops at 3 p.m. on Monday and returns an ordinary token for continuing the turn, that token runs out at 3 p.m. on Tuesday. The 24-hour clock starts at the response that delivered it. Handing the token to another workspace or another organization does not work, since use is limited to the pair that received it. Both rules govern the resumption token in Resumable Messages (beta); the `available_on_other_model` kind lasts just 5 minutes.